Current-turn thinking remains in Claude's context for the length of a tool loop on the Claude API. A tool loop is one assistant turn made of several requests, and the reasoning that Claude wrote in an earlier request is still present when a later request of that turn is served. This holds on every model, including Claude Opus 5.6, Claude Sonnet 4.6 and Claude Haiku 4.5. The application sends those thinking blocks back in their original order along with each tool result.